**How to Draft the Synopsis in the NIH/FDA Protocol Template**

The Synopsis is Section 1.1 of the NIH/FDA clinical trial protocol template that ships with the clinical-trial-protocol skill in Anthropic's anthropics/healthcare repository. It takes the form of a table of fields and descriptions.

1. **Lay out all ten fields in order.** They are Title, Study Description, Objectives, Endpoints, Study Population, Phase, Description of Sites/Facilities Enrolling Participants, Description of Study Intervention, Study Duration and Participant Duration.

2. **Keep the Study Description short.** The template says it "should be only a few sentences in length," and it must include a brief statement of the study hypothesis. Put the detailed schematic of all visits in Section 1.2 Schema and the schedule of assessments in Section 1.3 Schedule of Activities.

3. **Carry objectives over from the body of the protocol.** List the primary objective and the secondary objectives, and make sure they are the same ones that appear in the body. This field aligns with Primary Purpose in clinicaltrials.gov.

4. **Treat endpoints the same way.** The primary endpoint and secondary endpoints should match those in the body of the protocol. Their counterpart in clinicaltrials.gov is Outcome Measures.

5. **Fill in two separate durations.** Study Duration is an estimate, in months, running from the opening of enrollment to the completion of data analyses. Participant Duration is the time, for example in months, that one individual participant takes to complete all participant visits.

6. **Delete the italic instructions.** The template's preface says that instruction text, shown in italics, should be removed, and that angle brackets such as `<Full title>` mark places to insert study-specific information.